A consultant is writing a nightly script that lists how Claude is set up in a media company's Slack channels. He needs to tell the client what credential to give him and who has to create it.

The script calls the Claude Tag API, whose `/v1/organizations/claude_tag/` endpoints read and change Claude Tag settings on Slack channels and workspaces. It is in beta for Claude Enterprise organizations, with the `experimental-claude-tag-2026-10-21` beta header.

The credential is an Admin API key. The organization's primary owner creates it in claude.ai, with the `read:claude_tag` or `write:claude_tag` scope. A listing script calls for `read:claude_tag`, while one that changes settings calls for `write:claude_tag`.

He should confirm the organization type first. The Claude Tag API is not available to Claude Platform (Claude Console) organizations, so a client with only a Console organization can't use it.